Late in the semester, a physics student named Wei is stuck on a multi-step proof. Everything required is already in the problem statement, so searching online would add nothing. He wants Claude to consider more than one route before committing to an answer.

Extended thinking is the Claude feature for this. It shines on complex reasoning tasks that don't require recent info from the web, and it allows Claude to explore multiple angles before reaching a conclusion. Solving mathematical problems is one of its typical uses.

Wei enables extended thinking and pastes in the problem. The condition about recent information matters when choosing. If his question depended on something current, such as a recent news headline, Claude's web search feature would be the better fit, and a broad multi-source report would call for Claude's research feature.